**Q: Our reviewers can take several minutes to approve a tool call from a Claude Managed Agents session. I assumed the C# SDK kept handling other events in the background during that wait. Does it?**

Not with the basic event loop. That loop is an `await foreach` over the session's stream, and it deals with tool calls one by one:

```csharp
using var stream = await client.Beta.Sessions.Events.WithRawResponse.StreamStreaming(session.ID);
await foreach (var e in stream.Enumerate())
{
    // an approval or a custom tool run here holds up the next event
}
```

While your approval function waits for a person, or a custom tool does slow work, nothing further is read. Hand approvals and long-running tools to separate tasks, so the loop goes straight back to the stream. Managed Agents also has client rules for asynchronous tools, and a client that works this way should follow them.